One hub, two encoding guides and three observability skills add up to six listed skills in a single Claude marketplace plugin. The hub is `bitmovin`. Live encodings are handled by `bitmovin-encoding-live` and video-on-demand encodings by `bitmovin-encoding-vod`. Ad operations reports come from `bitmovin-observability-ad-report`, analytics collector setup from `bitmovin-observability-collector-integration`, and diagnosis of a moved playback-quality metric from `bitmovin-observability-root-cause-analysis`. The plugin that bundles them is Bitmovin.